Anthropic's Claude on Google Cloud page includes customer support and financial analysis among its use cases. Customer support is described as handling ticket triage, complex inquiries, and multi-step support workflows with the context and conversational tone customers expect. Financial analysis is described as taking teams from entry-level analysis to advanced predictive modeling, moving beyond manual processes to intelligent risk management.